**Reusing files from an earlier code execution turn**

*So in request one Claude writes a file with code execution, and in request two I'd like it to keep working on that same file. No Agent Skills involved, just Go and the Messages API. What ties the two requests together?*

The container id does. Read it from the first response and hand it back through the `OfString` variant of `Container` in the Anthropic Go SDK:

```go
if response.Container.ID != "" {
    next.Container = anthropic.MessageCreateParamsContainerUnion{
        OfString: anthropic.String(response.Container.ID),
    }
}
```

`next` is your second `anthropic.MessageNewParams`. The same move applies when you continue after a `pause_turn`. It works on the non-beta `client.Messages.New`. `OfString` is for requests without skills; if you later add skills, switch to `OfContainers`, which holds the `ID` together with the `Skills`.